# How to list memory stores on Amazon Bedrock with curl

The beta List Memory Stores (Amazon Bedrock) endpoint of the Claude API is `GET /anthropic/v1/memory_stores`. One call returns one page of memory stores, the named resources that you attach to a session by ID, with the newest store first.

**1. Build the URL.** The host is regional: `https://bedrock.$AWS_REGION.amazonaws.com/anthropic/v1/memory_stores`.

**2. Sign the request.** The call below uses AWS Signature Version 4 (SigV4) with the provider string `aws:amz:$AWS_REGION:bedrock`. The access key ID and secret access key go in `--user`, and the session token travels in the `x-amz-security-token` header.

**3. Set the Anthropic headers.** Both are optional. `anthropic-version` is a string and `anthropic-beta` is an array of AnthropicBeta values. Here they are `2026-10-21` and `managed-agents-2026-04-01`.

```bash
curl https://bedrock.$AWS_REGION.amazonaws.com/anthropic/v1/memory_stores \
    -H 'anthropic-version: 2026-10-21' \
    -H 'anthropic-beta: managed-agents-2026-04-01' \
    --aws-sigv4 "aws:amz:$AWS_REGION:bedrock" \
    --user "$AWS_ACCESS_KEY_ID:$AWS_SECRET_ACCESS_KEY" \
    -H "x-amz-security-token: $AWS_SESSION_TOKEN"
```

**4. Read the result.** A 200 response has two top-level fields. `data` is an array of `BetaManagedAgentsBedrockMemoryStoreListItem` objects, one per store. `next_page` is an opaque cursor that begins with `page_` when more results exist, and it is `null` when there are none left.

```json
{
  "data": [
    {
      "id": "memstore_01Wf3kQ8tZxB2mVr7HcJ4aNd",
      "archived_at": null,
      "created_at": "2026-03-15T10:00:00Z",
      "created_by_me": true,
      "name": "User Preferences",
      "resource_arn": null,
      "type": "memory_store",
      "updated_at": "2026-03-15T10:00:00Z"
    }
  ],
  "next_page": "page_N"
}
```

Because `next_page` is not null in this response, the single store shown is not the whole list.